**Session tests as the check for a grant**

Session tests, run in a fixed order, are the way to verify a workload authorization grant (beta) in self-hosted Claude Managed Agents, the feature that gets each agent an OAuth token for a protected MCP server. The validation endpoint for OAuth credentials is no substitute: it can't test a `wag` credential and answers with a `400` error. When any step fails, correct the cause, let 5 minutes go by, and run the complete sequence again in new sessions. Agents should rely on the grant only after that.